The `anthropic` package, Anthropic's Python SDK for the Claude API, installs with one pip command and requires Python 3.10 or later. Projects moving up from a 0.x release should expect breaking changes. The v1 migration guide lists them and is published at github.com/anthropics/anthropic-sdk-python/blob/main/MIGRATION.md.

```bash
pip install anthropic
```